# Design note: what a Claude Desktop bootstrap server controls

Claude Desktop fully trusts its bootstrap server, the organization-hosted HTTPS endpoint that returns each user's configuration as JSON. The boundary between server-set and device-set keys shows how far that trust reaches.

**Tools the server can deliver.** The `managedMcpServers` key accepts entries of any transport. A response can list remote MCP servers over `http` or `sse`, the built-in `microsoft365` and `websearch` connectors, and local `stdio` commands. The last kind matters most for security: a `stdio` entry names a command executed on the user's device, so a bootstrap response is able to start local processes. One filter still applies. When an entry's server URL or OAuth authorization-server URL is loopback or isn't HTTPS, the app drops the entry, and the desktop log notes the dropped keys with the reason.

**Plugins and skills.** An organization has two routes. Returning `allowedPluginMarketplaces` in the bootstrap response delivers them over the network, and the `org-plugins/` directory delivers them through the filesystem.

**Keys the server can't touch.** A small set, labeled MDM only in the configuration reference, is read from the device and ignored in a response. Six of those keys define the app's relationship with the server: `bootstrapUrl`, `bootstrapOidc`, `bootstrapHeaders`, `bootstrapHeadersHelper`, `bootstrapEnabled`, and `trustBootstrapDelivery`. They state which server to contact, how to sign in to it, and whether to trust it. Keeping them on the device means that a response can't name a different bootstrap server, change the sign-in method, or change whether it is trusted.